Shorter calls can be bought on the Claude API by having the model spend fewer tokens, at the price of some capability. The tokens do not come out noticeably faster; there are simply fewer of them to wait for. The spending in question covers thinking, text and tool calls, split in proportions that depend on the model. The setting that makes this trade is effort, set to a lower level.